**Refresh on our linked Google Cloud project returns “Couldn’t verify access”. What are the steps to restore access? I was going to paste in the number shown in the account list.**

Use the project ID. The number that the **Linked accounts** page displays for a Google Cloud project isn't what you enter. In Anthropic's Verification Portal, the sequence goes like this:

1. Open **Linked accounts**, click **Link account**, and enter the account that's already linked, which for you means the project ID.
2. Run the setup that the portal displays.
3. Click **I’ve granted access**, followed by **Verify**.

An AWS account or Azure subscription follows the same sequence. Your project remains linked while you do this.